`ocsp.digicert.com`, `crl3.digicert.com`, and `crl4.digicert.com` are the DigiCert hosts to allow, where possible, over HTTP on port 80 for Windows devices that run Claude Desktop on third-party (3P). Windows asks DigiCert whether the certificates that signed Claude Desktop are revoked, for example when the `.msix` package is installed. The app's Windows service also has Windows run the check, even while the app is closed.